**Analyzing outside data without leaving the deck**

Priya runs operations for a regional chain of garden centers. Each quarter she flips between her sales figures, a notes window and her slides, copying numbers across and losing her place every time she switches. She wants to do the analysis where the presentation lives.

Claude for PowerPoint fits this job. It is an add-in that can pull in data from outside sources and help analyze that data directly in the deck. Priya can bring her figures in by uploading a file with the plus button or by using a connector, which is an integration with a tool such as Google Drive. She then asks Claude to surface the insights. The raw information becomes presentation-ready findings, and she does not have to move between tools to get there.